**Sign-in opened a browser, and now Microsoft blocks the requests**

An agency's Conditional Access policy already requires a managed device. One statistician signs in to Microsoft from Claude Desktop through a browser window, and Claude's calls are then refused, while her colleagues have no trouble.

Under a policy that requires a compliant or managed device, sign-in to the Microsoft 365 connector in Claude for Government must carry a device-identity claim. Brokered sign-in, which uses the operating system's account picker, supplies the claim directly. Browser sign-in supplies it only if the browser is integrated with device identity, such as Microsoft Edge signed in with the work account on an Entra-joined Windows device, or a macOS browser with the Enterprise SSO integration deployed.

Claude Desktop falls back to browser sign-in automatically whenever the broker is unavailable, so the browser window is the clue. Her administrator can either meet the brokered sign-in requirements or use such an integrated browser.